**Matching an MCP widget to its host's look and mode**

For an MCP app widget's colors and fonts to match the chrome of the host that displays it, the widget feeds the host's CSS tokens into `applyHostStyleVariables()`. It also needs to know whether the host is `"light"` or `"dark"`, which display mode is active, and which modes `requestDisplayMode` may target. The messaging reference in Anthropic's `build-mcp-app` skill finds all of these in the `@modelcontextprotocol/ext-apps` host context: the tokens in `styles.variables`, light or dark in `theme`, the current mode in `displayMode`, and the valid targets in `availableDisplayModes`.